A car-rental company's fleet agent reshuffles vehicles between branches, and its developer keeps a hand-made list of tool names to guess which actions are waiting for a manager. The list is often wrong.

Claude Managed Agents (beta) puts the answer on the event. In the Rust SDK, `AgentToolUse`, `AgentMcpToolUse` and `AgentCustomToolUse` events each have an optional `evaluated_permission` of type `BetaManagedAgentsAgentEvaluatedPermission`, whose values are `Allow`, `Ask` and `Deny`. A call marked `Ask` is paused until the client sends a `user_tool_confirmation` event for it.

```rust
use anthropic::types::beta::sessions::events::BetaManagedAgentsAgentEvaluatedPermission as Permission;

let waiting = call.evaluated_permission == Some(Permission::Ask);
```

The decision should come from a person, such as the branch manager, or from a rule that the developer writes. If nobody is watching the run, deny the call. Allowing every paused call is never the right answer.